What blocks a launch at one company may be waved through at another, so Anthropic's product-legal plugin keeps a company-specific calibration table, built from past launch reviews. The table sits under the `## Risk calibration` heading of `~/.claude/plugins/config/claude-for-legal/product-legal/CLAUDE.md`. Comparing an incoming question with the patterns in that table is the entire job of the `is-this-a-problem` skill in anthropics/claude-for-legal, which reads the table before it triages anything.